Hunting for a note that a coworker once attached to a security sign-off, a developer at a sheet-music store plans three routes: look on screen, download the report, and, failing that, pull it with a script.

All three come up empty in one specific case. Some organizations cannot save attestation comments on the Security posture page in claude.ai because of their data-handling settings. An attestation is the value that a member saves on a control. A comment saved before those settings applied is still stored with its attestation, but the page hides it. Nobody in the organization can read it on the page, in the report downloaded from the page, or through the Compliance API.

The note therefore exists but is out of his reach. When a save is refused for this reason, he contacts the Anthropic account team, and avoids retrying or clearing first, either of which can destroy the comment.